**Pick one plugin first** is a blocking finding in the Claude plugin directory's developer portal. It appears on selecting **Submit for review** when the submission hasn't been narrowed to a single plugin. The portal takes one plugin per submission. In a marketplace repository that holds several plugins, each plugin folder, meaning each folder that contains `.claude-plugin/plugin.json`, has to be validated on its own and submitted on its own.